For the second time this month, a staff engineer named Hye-jin finds herself typing out for the team's AI agent how pull request descriptions should be laid out. Claude Academy offers human-agent teams a simple trigger: when you explain the same thing twice, turn it into written instructions for the agent. Agent Skills fit this need, since written skills let an agent reuse a team's ways of working. Hye-jin writes her explanation down once as a skill instead of repeating it in chat. Claude Academy has a tutorial on teaching Claude your way of working using skills, and a course for engineering teams called Introduction to agent skills. The Agent Skills overview in the docs is the technical reference for whoever sets the agent up.